**Q: I've automated plenty of reports, but not with Claude's PowerPoint Skill. What does a prompt that controls layout, charts and colors look like?**

Write it slide by slide, as the Claude Cookbook notebook "Claude Skills for financial applications" (October 15, 2025) does for the `pptx` Skill in a beta Python request to `claude-sonnet-5-5`. The prompt gives the slide count, then each slide's title, layout, chart type (column or line) with its data values, and bullet text. Design instructions come last. An excerpt:

```text
Create a 4-slide executive presentation for Q4 2024 financial results:
Slide 2 - Financial Highlights:
- Title: "Q4 2024 Performance Highlights"
- Create a two-column layout:
Left side - Key Metrics:
• Operating Cash Flow: $2.85M
Right side - Column chart showing quarterly revenue:
Q1 2024: $12.5M
Q2 2024: $13.2M
Q3 2024: $13.8M
Q4 2024: $14.5M
Use professional corporate design:
- Dark blue (#003366) for headers
- Clean, modern layout
```